A hotel group runs a lobby concierge chat on `claude-haiku-4-5-20251001` through the Claude API, a banquet planner on `claude-opus-5-6` through Claude Models on Google Cloud (Anthropic managed), and a supplier-research job in Managed Agents. The lead engineer wants all three to report which part of a prompt changed when cached reads drop.

Cache diagnostics covers two of the three. The feature compares a request with the previous one and identifies the first point of divergence. It is available for all models on the Messages API, on the Claude API and on Claude Models on Google Cloud (Anthropic managed). The concierge and the planner therefore only need a `diagnostics` object on every request, with `previous_message_id` set to `null` at first and to the prior response `id` afterward.

The supplier-research job is the exception, because cache diagnostics is not available in Managed Agents.